An IT generalist at a small architecture studio is writing an inventory of what each add-on to Claude exposes. For the one that handles postal mail, he has noted the tools that act on individual letters and now needs those that describe the account and mailbox around them.

The add-on is LZ Virtual Mail, the Claude Marketplace listing for LegalZoom Virtual Mail, which digitizes business and personal post. Its tools for account, mailbox and reference information include `get_current_user`, `get_inbox_overview` and `get_field_reference`, four listing tools named `list_inboxes`, `list_folders`, `list_recipients` and `list_tags`, and `ping`. Several names echo the listing's features: mail is organized with folders and tags, can be found by recipient or tag, and mailbox status can be reviewed. His inventory should also record that a LegalZoom Virtual Mail account is required.